During a rehearsal for an online choir concert, the organizer's embedded meeting refused to start, and the browser console showed only a number. Her nephew, who had set up the page, needed to find out what the number meant.

The Zoom Meeting SDK Web skill, which ships in the partner-built Zoom plugin in Anthropic's knowledge-work-plugins repository, has a troubleshooting index for this. It describes the SDK's error codes as falling in the 3000-10000 range and says that all of them are listed in the file `troubleshooting/error-codes.md`. A number from a failed `join` call that sits in that range can be looked up there. The index also names a second file, `troubleshooting/common-issues.md`, for quick diagnostics and fixes, which is the place to turn when there is a symptom and no code to search for.